**Stopping the cached prefix where the common text stops**

A translation service reuses one long style guide across thousands of Claude API calls, each followed by a different passage. Only the style guide can ever be read from cache again, since prompt caching matches on an exact prefix. Letting the platform choose through top-level automatic caching would set the breakpoint past the passage. The developer therefore tags the final shared block with an explicit `cache_control` marker and leaves the passage after it unmarked.

```json
"system": [
  {"type": "text", "text": "<style guide>", "cache_control": {"type": "ephemeral"}}
]
```